For PDFs, `content_too_large` signals that adding the fetched file would take a Claude API request beyond the PDF page or size limits. The code arrives in the `web_fetch_tool_result` block from the web fetch tool. Those limits also count PDFs and images that are already part of the conversation, so taking them out can allow the fetch to go through.

```json
{
  "type": "web_fetch_tool_result",
  "tool_use_id": "srvtoolu_a93jad",
  "content": {
    "type": "web_fetch_tool_result_error",
    "error_code": "content_too_large"
  }
}
```